**What to install before building an MCP server in Python**

A developer who wants to write an MCP server in Python, so that Claude can use custom tools, begins by preparing an environment. Claude Academy's MCP server course calls for a fresh virtual environment running Python 3.11 or newer, and then one pip command within it:

```bash
pip install "mcp[cli]"
```

What this command installs is MCP's official library for Python, known as the MCP Python SDK.